**What comes back after a change**

Hiroshi builds an admin dashboard for a bike-rental startup. After each edit to a stored service secret, he wants to refresh the row on screen, and he has been sketching a second lookup call to fetch the new values.

The edit's own response supplies them. The Claude API's beta Update Bundle Credential endpoint changes a secret that a Claude Tag Bundle holds for an outside service. On success it returns HTTP 200 with the credential object, which has these fields:

- `id`, `bundle_id` and `type`
- `display_name`
- `allowed_hosts` and `path_prefixes`
- `auth`
- `read_only`
- `created_at`, `updated_at` and `last_used_at`

Hiroshi can fill the row directly from those eleven fields. The update is all or nothing: if any field is refused, no field is stored, so after such a refusal his dashboard should keep showing the old values.